Raúl asks Claude Code to create an invoice through his billing service's tool. The connection drops before any answer comes back, and his first instinct is to say "try again."

The tool comes from an MCP server, and the failure shows up in Claude Code with one of these wordings:

```
closed (ECONNRESET) before tool "<tool>" answered
failed with a TLS error (EPROTO) before tool "<tool>" answered
```

Both say that the connection failed before the tool answered. Neither tells him whether the tool did its work. The step to take is to check whether the tool call ran before retrying it. Raúl opens his billing service and looks for the invoice. If it's there, a retry could create a second one. If it's missing, he asks Claude to make the call again.